# Code review: LiteLLM gateway for the Claude Office add-ins

**Change description.** Route Claude for Excel and Claude for Word through LiteLLM to Microsoft Foundry, using `gateway_api_format: anthropic`. The team wants code execution and one MCP connector.

```yaml
model_list:
  - model_name: claude-opus-4-7
    litellm_params:
      model: azure_ai/claude-opus-4-7
      api_base: https://your-resource.services.ai.azure.com/anthropic
      api_key: os.environ/AZURE_API_KEY
      extra_headers:
        x-api-key: os.environ/AZURE_API_KEY

litellm_settings:
  drop_params: true

general_settings:
  master_key: os.environ/LITELLM_MASTER_KEY
```

**Comment 1: preserve the response `id`.** With the `anthropic` gateway format, the add-in reads the `id` in the gateway's response to learn where requests end up. Please confirm that Foundry's response ID comes through the gateway unchanged.

**Comment 2: state the hosting type.** Code execution works on gateways that the add-in detects as routing to Foundry or the Anthropic API, where the provider allows it. On Foundry the deployment must be hosted on Anthropic, and one hosted on Azure won't provide it. Moving this route to Bedrock or Vertex AI later would remove code execution.

**Comment 3: assign the connector to an admin.** Behind a gateway, the only connectors are remote MCP servers that the admin configures. Users get no connector directory and can't add servers themselves, so the rollout shouldn't assume that connectors seen under a Claude account, such as S&P and FactSet, appear on their own.

**Comment 4: add a capture to the test plan.** When authorizing the connector, verify that the `POST` exchanging the authorization code leaves from the add-in frame and reaches the connector's authorization server. It includes `code_verifier`, the locally generated PKCE secret, which should show up in no request to `pivot.claude.ai`. The equivalent exchange for Vertex AI sign-in goes to `oauth2.googleapis.com` with `client_secret`.